Level 4 of the testing guide in the command-development skill, part of Anthropic's plugin-dev plugin, is argument testing for Claude Code slash commands. It checks four things: positional arguments (`$1`, `$2` and so on) work, `$ARGUMENTS` captures all arguments, missing arguments are handled gracefully, and invalid arguments are detected. It follows Level 3, manual command invocation.